A first-time contributor who opens a pull request against anthropics/k12-teacher-skills, the GitHub repository of agent skills for Claude for Teachers, will get a comment from a bot. Replying to that comment is how the contributor signs, and each person has to do it only once. Until the signature is in place, the contribution cannot be accepted. The document being signed is Anthropic's Contributor License Agreement, or CLA, which the repository's CONTRIBUTING.md requires, and the bot that asks for it is the CLA bot.